To test whether repeated prompts were getting cheaper, an engineer on a hotel-booking assistant sent the Claude API two calls. Each call went through a prompt builder that stamped the current time at the top of the system prompt. The result told her little about whether caching was set up properly, since the two requests differed. Dynamic content above a cache breakpoint (the marker for the end of a cacheable prefix) is a known cache-breaker.

The better test is a cache probe, a scratch script that checks prompt caching. It sends one representative request twice, and the two requests must be byte-identical. She builds a typical booking request once, keeps that exact payload, and submits it two times with nothing regenerated in between. The request should resemble real traffic: the minimum cacheable prefix differs by model, so a tiny test prompt may not cache at all. She then reads `cache_read_input_tokens` on the second response.